A toy company's attorney is asked to approve an online campaign, and she worries that a review might rest on rules that have since changed. The marketing-claims-review skill in the `product-legal` plugin of Anthropic's claude-for-legal repository puts research ahead of clearance. Before clearing copy, Claude is told to research the currently operative advertising and substantiation standards for the applicable jurisdictions and media.

The skill's examples are FTC, NAD, state UDAP regimes, sector regulators for healthcare, financial and children's products, and platform-specific policies. Claude is to cite primary sources with pinpoint references. When the current standard cannot be verified, the instruction is to flag it for attorney verification: "do not state a rule you haven't confirmed." In that case the attorney is meant to receive a flagged point to check instead of an unconfirmed rule.